A Claude-powered agent that assembles drone-inspection reports normally works through a long series of requests per task. Now and then an eval attempt is marked complete with score 0 after a moment and barely any requests. The developer would like to drop such rows, but deleting them after seeing the totals would let the results steer the choice.

Eval hill-climbing (`/claude-api hillclimb`) handles these anomalous zeros with a scrub predicate, a rule that says which attempts get excluded. One example is an attempt that completed with score 0 at a wall-clock time and request count far below the task's normal floor. The predicate is pre-registered: it is decided before any scores exist. Both figures are then reported, the raw score with every attempt and the scrubbed score without the matching ones, so readers can see what the rule removed.